**Google Cloud lists two flavors of Claude Models, Anthropic managed and Google managed. Does either one lack parallel tool calls over the Messages API?**

Neither does. Parallel tool use, meaning several `tool_use` blocks in one assistant turn, has the status Available through the Messages API on both variants, for all models. The full list of platforms with that status for the Messages API is:

- Claude API
- Claude Platform on AWS
- Amazon Bedrock
- Amazon Bedrock (bedrock-runtime)
- Claude Models on Google Cloud (Anthropic managed)
- Claude Models on Google Cloud (Google managed)
- Microsoft Foundry

The two Google Cloud variants differ only when you look beyond the Messages API: the Anthropic managed one also lists parallel tool use through Managed Agents, in beta, and the Google managed one does not.